**Q: Suppose Claude runs a script in the sandbox and that script launches terraform or npm. Do my path rules reach those child processes, or only the top-level command?**

They reach the child processes. Claude Code enforces the `sandbox.filesystem` lists, such as `allowWrite`, `denyWrite`, and `denyRead`, at the operating system's sandbox boundary. As a result, the lists apply to every subprocess that a sandboxed command starts, including tools like `kubectl`, `terraform`, and `npm`.

If `denyRead` contains `~/.pgpass`, for instance, a subprocess spawned by the sandboxed script can't read that file either. This covers sandboxed commands only. A command that runs outside the sandbox through `sandbox.excludedCommands` has the same access to files that you have.